**The "Custom" role requirement in Claude Enterprise**

The "Custom" role, selected in Organization settings > Members, is what makes custom role permissions apply to a Claude Enterprise member. Without it they have no effect. Consider an identity provider (IdP) group that is mapped to User through group-to-role mapping, while the same group, synced by SCIM, is assigned to a custom role. Its members get their permissions from User, and the custom role does nothing. To use custom roles, map the IdP group to "Custom."